The argument list of `$client->beta->agents->update()`, the PHP SDK (1.0.0+) method for changing a Claude Managed Agents agent, mixes one positional argument with named ones. The agent ID comes first and has no name. After it, `version:` carries the agent's version, such as `$agent->version`, and each field being changed gets its own named argument, for example `system:` for the system prompt.

```php
$updatedAgent = $client->beta->agents->update(
    $agent->id,                 // positional
    version: $agent->version,   // named
    system: 'You are a helpful coding agent. Always write tests.',
);
```